# Decision Guide: Preparing a Call List with lead-triage

These are the decisions that the lead-triage skill in Anthropic's Small Business plugin asks Claude to make when it builds a prioritized call list for a business owner and proposes times for the calls.

**1. Does the contact belong on the list?** Look at `lifecyclestage`, the contact's lifecycle stage.
- If the value is Lead or MQL, include the contact.
- If the stage is blank, include the contact and attach the warning "⚠ Lifecycle stage not set — confirm this is a lead before calling."
- For any other value, leave the contact off. The filter is strict because phoning a `Customer` or `Evangelist` as a lead prospect is embarrassing.

**2. Is the engagement recent?** Engagement signals, such as email opens, are capped at 30 days so that stale data cannot inflate a score.
- Only signals from within the last 30 days feed the engagement score.
- If every signal is older than 30 days, set the engagement score to 0 and put this in the talking point, with the last date: "Engagement signals are stale (last: [date]) — approach as cold outreach."

**3. Is the time actually free?** Fetch the owner's Calendar for the next two business days before suggesting any slot, since proposing a time the owner has already booked erodes trust immediately.
- A window with no existing events, allowing a ±15-minute buffer, can be proposed.
- If those two business days hold no free window, tell the owner so and offer to look further out.